**Apart from what I submit, what else ends up inside a user profile?**

I'm documenting our Claude Platform integration and want an accurate list. Do prompts and replies get attached over time?

**Answer:** They don't. Conversation content is not part of a user profile, which is the record that lets Anthropic tell one end customer's requests apart from the rest of your traffic. Your list needs two items. The first is whatever details you send about the end customer, such as a name or metadata, all of them optional. The second is status that Anthropic itself sets: any program status and any enforcement status. A profile holds nothing beyond those two.